**Finding out who decided on a spend limit increase request, and when**

*"We have several admins handling these. Can I see from the response which one made the call and at what time?"*

Three fields on the `BetaSpendLimitIncreaseRequest` object cover this in the Claude API's beta organization API, including the object returned by the deny endpoint. `resolved_by` identifies who approved or denied the increase request, and it can be `null`. `resolved_at` holds a date-time string or `null`. `resolution` describes how the request was resolved and stays `null` for as long as the request is pending.

Don't confuse `resolved_by` with `actor`: the `actor` field names whoever submitted the request, not whoever ruled on it.